Successful sign-ins through Google, Apple or Microsoft have their own entry in the Claude Compliance API's activity feed. To learn which social identity provider a user signed in with, read the entry's `provider` value: `"google"`, `"apple"` or `"microsoft"`, with `"unspecified"` as a fourth possibility that a parser should accept. In the results of `GET /v1/compliance/activities`, these entries have the type `social_login_succeeded`.